A direct call to KMS with the bucket's key is not something Anthropic's ingest, read or maintenance role can make on a customer-held Enterprise Frontier Safeguards (EFS) S3 bucket. Their encrypt and decrypt permissions (`kms:GenerateDataKey`, `kms:Decrypt`) take effect only when Amazon S3 in the stack's region is the path of the request. The media erasure role goes further and holds no KMS grant. In the CloudFormation template, the limit on the first three roles is a `StringEquals` condition requiring `s3.${AWS::Region}.${AWS::URLSuffix}` as the value of `kms:ViaService`.